**Decision Guide: Moving Toward Zero Trust**

Zero trust architecture, as Anthropic's guidance "Preparing your security program for AI-accelerated offense" describes it, means authenticating and authorizing every request between services as if it came from the internet. The cases below match common situations to Anthropic's recommendations.

**If you need a roadmap for adopting it in stages,** two are named: CISA's Zero Trust Maturity Model and the NCSC's zero trust principles. Both provide staged adoption paths.

**If you want protection before the full program is finished,** deploy an identity-aware access proxy. Anthropic acknowledges that full zero trust is a multi-year program. The proxy places device-verified access, gated by multi-factor authentication (MFA), in front of internal services without fundamental changes to their architecture.
- On a major cloud provider, a native option is available.
- On-premises or across multiple clouds, several open-source and commercial alternatives exist.

**If a stolen credential alone could open production,** tie access to verified hardware. Only managed employee devices with attested hardware identity should reach production systems and sensitive internal tools, together with phishing-resistant two-factor authentication such as FIDO2 or passkeys. Calls from one production service to another should be rooted in hardware identity as well.

**If one compromised machine could reach unrelated systems,** isolate services by identity. Anthropic's examples are a compromised build server, which should not be able to query production databases, and a compromised laptop, which should not be able to reach build infrastructure. Enforcement belongs at the receiving end: every workload carries its own cryptographic identity, and each service accepts connections only from the specific callers that its policy names.

**If you currently rely on network segmentation for isolation,** treat it as a backstop. Anthropic says segmentation can still reduce blast radius and noise.